Getting an audit report that lists real issues depends, in Anthropic's account, on two stages: a parallel search of a service or repo, followed by independent verification of each finding. The pattern has served bug hunts across whole codebases, optimization audits guided by a profiler, and security audits, and Anthropic says it also suits hardening passes over auth checks, input validation, and unsafe patterns. Early access users and Anthropic's internal teams ran such jobs with dynamic workflows in Claude Code.